**The approval succeeded, then the code exchange reported a conflict**

An approved link can still fail in the Claude Platform OAuth linked billing beta: if a competing connection was made after the approval, the token endpoint refuses the code exchange. An app therefore handles this conflict in two places. The other place is its redirect URI, where the error comes with `state` provided the person returns. There, if the organization was the side already connected, `auth.claude.com` has by then told the person to get in touch with the developer and quote the code, `user_profile_already_linked`.